**Member list CSV export before a Claude Enterprise role migration**

The member list export, found under Organization settings > Members in a Claude Enterprise organization, produces a CSV file of current members. An admin should run this export before making any changes for role-based permissions, the feature that gives teams different access through custom roles. The CSV serves as a backup: if something goes wrong during migration, it is the reference for restoring access.